**`--header` and file-based server settings in the MCP Inspector CLI**

`--header` overrides the headers stored in a catalog or config file for a single run of the MCP Inspector CLI client, and it leaves the file's timeouts and OAuth settings in place. The file otherwise governs the connection. When the server comes from it, the per-server headers, timeouts, OAuth, protocol era (legacy or modern), and roots all apply, resolved exactly as the Inspector's TUI and web client resolve them.